# Zoom MCP Tools Compared by Missing-Scope Error

A scope is a named permission on an access token. The error reference in the `zoom-mcp` skill of the partner-built Zoom plugin (anthropics/knowledge-work-plugins) records which scope each of six Zoom MCP tools complained about during testing. The values are observations from those tests.

| Area | Tool | Observed in testing |
|---|---|---|
| Meetings | `search_meetings` | `meeting:read:search` |
| Meetings | `get_meeting_assets` | `meeting:read:assets` or `meeting:read:assets:admin` |
| Recordings | `recordings_list` | `cloud_recording:read:list_user_recordings` or admin/master variants |
| Recordings | `get_recording_resource` | `cloud_recording:read:content` |
| Docs | `get_file_content` | `docs:read:export` |
| Docs | `create_file_with_content` | `docs:write:import` worked with user OAuth |

Within each area, the two tools pointed to different scopes. Searching meetings and fetching their assets produced separate errors, as did listing recordings and retrieving a recording resource. The file-creation tool has an added wrinkle. It worked with `docs:write:import` under user OAuth, while a server-to-server (S2S) runtime error surfaced `docs_import:write` aliasing.

Scope checking is the third of four steps in the plugin's debugging checklist, which says to verify the exact MCP-specific scopes and not only adjacent REST scopes. Two steps come before it: confirming that the client can discover the current MCP tool list through `tools/list`, and confirming that the bearer token is fresh. The step after it is to re-discover the target meeting or recording in place of reusing guessed IDs.